**Q: Can Claude Cowork do retro prep automatically every Friday?**

Yes, with a scheduled task, which is Claude Cowork's recurring job. Create one by asking Claude to set it up or by opening **Scheduled** in the sidebar. An example request:

```
Set up a scheduled task for every Friday at 3pm: run /tech-debt on the cycle that just closed and /standup on the last two weeks, write both to Platform/retros/<sprint>/, and post the handoff to #oncall-platform.
```

Here `/tech-debt` and `/standup` are Engineering plugin skills that draft the sprint retro and the on-call handoff. Each Friday at 3:00pm the task runs both, writes the documents to the dated retro folder and posts the handoff to the on-call channel.